A computer science student installed Claude Code globally with npm at the start of term. Classmates keep mentioning features that she doesn't have, and she suspects that her copy has stopped updating itself.

Two additions in Claude Code 2.1.153 help her check. First, Claude Code shows a notice when an npm global install can't auto-update. The notice appears one time only, so it is easy to miss. The `/doctor` command, run inside a session, lists the fixes. Second, `claude doctor`, run from the shell, shows the result of the last update attempt:

```bash
claude doctor
```

The Claude Code README also marks installation via npm as deprecated. For macOS and Linux, the method that it recommends is this one:

```bash
curl -fsSL https://claude.ai/install.sh | bash
```